Three kinds of tools are distinguished in the events of a Claude Managed Agents (beta) session. When the agent calls a tool that you defined, you see `agent.custom_tool_use` and, provided the call is allowed, you send back `user.custom_tool_result`. Running bash, a file operation or another prebuilt tool produces `agent.tool_use` followed by a result in `agent.tool_result`. A tool on an MCP server appears as `agent.mcp_tool_use`, with its output in `agent.mcp_tool_result`.